**Using the native Entra sign-in for a managed MCP server**

An administrator who wants a managed MCP (Model Context Protocol) server in Claude Desktop on 3P to authenticate through the operating system's Microsoft Entra broker edits the server's entry. Three fields become mandatory in its `oauth` object: `tenantId`, `clientId` and `scope`. The field that selects the broker sits beside them:

```json
"authFlow": "broker"
```

The tenant must be commercial or Microsoft 365 GCC. Where the broker is unavailable, as on Linux, the server falls back to the system browser.